A spend cap increase request on Claude Enterprise asks an admin to raise a ceiling on consumption. It should be treated as a prompt to look and not as an automatic yes. Before approving one, the admin confirms that the extra spend is justified rather than a symptom of something else, such as the most capable model being used for routine work.